**`mcp_servers` versus `vault_ids`: two scopes in one session**

`mcp_servers` and `vault_ids` work at different levels in a multiagent session of Claude Managed Agents (beta). Each agent definition declares its own MCP servers and tools, so those are agent-scoped. The `vault_ids` given at session creation are session-scoped and apply to every thread, meaning the context-isolated event stream in which each agent runs. For MCP servers to authenticate, the session needs a vault credential for every server that any of its agents uses, including servers that only a subagent declares.